Saving a login in Claude and signing in to a site are separate actions. After Claude signs in, the browser it used can stay signed in until the site ends the session or someone signs out. How long depends partly on the browser. The cloud browser, used by Claude and Claude Duet, can stay signed in for up to seven days after it's last used, and in Claude Duet this applies across your chats and tasks. The built-in browser in Claude for Mac can stay signed in for future sessions on that computer. Saved logins are in beta on Pro, Max, and Ultra plans in the US, rolling out gradually.